**Retrospective: the report generator that kept redefining its agent**

*Background.* A small team built a report generator on Claude Managed Agents, Anthropic's beta harness for running Claude autonomously. It worked, but a cleanup pass found three habits carried over from an earlier design.

*Finding 1: a new agent for every report.* Each request began by creating an agent with the same model, system prompt, tools, MCP servers and skills as the last one. Those five items are what an agent holds, and none of them changed between reports. An agent is meant to be created once and referenced by its ID from session after session. The team now stores that ID.

*Finding 2: confusion about what varies per task.* Managed Agents keeps configuration apart from execution. The agent defines what runs, and the environment defines where it runs. The session is the live instance that carries out one specific task and produces outputs. A session references both an agent and an environment, so those two must exist before it starts. For this application, only the session needs to be new for each report.

*Finding 3: treating the stream as the only record.* The application sent each user message as an event, then read results from the server-sent events (SSE) stream while Claude ran tools autonomously. That part was right: events are the messages passed between application and agent, and they cover user turns, tool results and status updates. The team, however, believed that anything it failed to capture from the stream was gone. The Managed Agents service keeps the event history, and the application can fetch all of it.

*Follow-up change.* Requests such as "add a summary table" now go to the existing session, because a session's filesystem and conversation history persist across multiple interactions.